**My understanding is that workspaces are irrelevant to the scope migration. Permissions are updated, so can I start sending our `org:billing_attribution` customers to re-approve today?**

Check one more thing first: the app must have a default workspace. In Linked billing, which is in beta under Claude Platform OAuth, requests made with a customer's own access token run in the OAuth app's default workspace. That workspace has to be in place before customers on the deprecated `org:billing_attribution` scope approve again for their own tokens.

The full order has three steps. Turn on `billing:attribution` and **Offline access** on the app's **Permissions** tab in the Claude Console, make sure that the app has a default workspace, and then have each customer approve again with `billing:attribution offline_access`.